**Stopping a wrong user profile from billing the wrong customer**

If your back end has a bug that names the wrong user profile, Linked billing's default lets the operator service account bill that other customer, since no customer token is needed. To remove this risk in the Claude Platform OAuth beta, first move all customers' requests onto their own access tokens. Then make each customer's own token the only thing that can bill them, which you do by switching off operator-only authentication.